**I need one Managed Agents session to run with a different system prompt. I figured I'd have to create a second agent, since that config is fixed on the agent. Right?**

A second agent isn't necessary. The system prompt is set on the agent object, but a session can override it. When creating the session, pass `agent` as `{type: "agent_with_overrides", id, version?, ...}`. This form can override `model`, `system`, `tools`, `mcp_servers` or `skills`, and the change applies to that session only. In the TypeScript SDK:

```ts
const session = await client.beta.sessions.create({
  agent: {
    type: "agent_with_overrides",
    id: agent.id,
    system: "You are a code reviewer.",
  },
  environment_id: environmentId,
});
```

The `version` field is optional in this form, which is why the example omits it. Other sessions that reference the same agent don't receive the override.